The `/legal-clinic:build-guide` skill in Anthropic's legal-clinic plugin finishes by offering a test run. Once the practice-area guide has been written, it proposes running `/legal-clinic:draft` under the pedagogy posture the supervisor just configured, meaning assist, guide or teach. The point of the run is that the supervising attorney sees what a student would see.